**Scheduled tasks and local folders**

A scheduled task in Claude runs at a set time, such as every Monday at 9:00 AM. When the task uses a folder on your computer, there is a condition: keep the computer on and awake, with the Claude desktop app open, so Claude can access the folder. This applies, for example, to a weekly Claude Cowork task that re-reads a local folder of brand guidelines.